**Dispatcher logs `failed to convert object version`. No sandboxes start. GKE hit 1.37.2-gke.1325000 mid-migration. Fix?**

In self-hosted Claude Managed Agents, this means an Agent Sandbox resource type still records `v1alpha1` as a stored version. Sandboxes neither start nor resume until that changes.

The patch below could make a type's objects unreadable. Ask Google Cloud support first unless you already patched every object to `v1beta1` on 1.36.3-gke.1767000 or a later 1.36 version.

```bash
kubectl patch crd sandboxes.agents.x-k8s.io --subresource=status \
  --type=merge -p '{"status":{"storedVersions":["v1beta1"]}}'
```

Apply the same patch to `sandboxclaims.extensions.agents.x-k8s.io`, `sandboxtemplates.extensions.agents.x-k8s.io`, and `sandboxwarmpools.extensions.agents.x-k8s.io`. Rerun `kubectl api-versions | grep agents.x-k8s.io` until only `v1beta1` appears. Then reinstall the sandbox chart for environments still on `v1alpha1`, and update owner references for the rest.